A developer who forecasts a monthly bill straight from a Claude cost search will overestimate it. Each model and effort pairing in the search can't rely on cache written by another, for two reasons: every model has its own prompt cache, and changing top-level effort on the Messages API alters the rendered prompt. Live traffic is cheaper by the cache rate. Unless each pairing is warmed first, its numbers should be annotated as cache-cold readings.